A platform engineer at a retail analytics company works inside a Google Cloud project and signs in with gcloud. A teammate handed her a lookup command aimed at `api.anthropic.com`, but her team uses Claude on Google Cloud, Anthropic managed, and she needs the matching version.

There, the Get User Profile endpoint is called on `claude.googleapis.com` with a gcloud access token. It returns a user profile, the record of an entity that a platform serves through the Claude API:

```bash
curl https://claude.googleapis.com/v1/projects/$ANTHROPIC_GOOGLE_CLOUD_PROJECT/locations/global/claudeOrganization/invoke/v1/user_profiles/$USER_PROFILE_ID \
    -H 'anthropic-version: 2026-10-21' \
    -H "Authorization: Bearer $(gcloud auth application-default print-access-token)"
```

She sets `ANTHROPIC_GOOGLE_CLOUD_PROJECT` to her project and `USER_PROFILE_ID` to the `uprof_...` ID. The path uses the `global` location, and `gcloud auth application-default print-access-token` supplies the bearer token for the `Authorization` header.